`event` and `payload` are the two fields in the JSON body of a Zoom Team Chat webhook, as shown in the Zoom plugin's Webhook Architecture guide. The `event` field gives the event type, for example `bot_notification`. The `payload` object holds data specific to that event, such as `accountId`, `toJid` and `cmd`.

```javascript
{
  "event": "bot_notification",  // Event type
  "payload": {                   // Event-specific data
    "accountId": "...",
    "toJid": "...",
    "cmd": "...",
    // ... more fields
  }
}
```